During rehearsal for a virtual conference built in Unreal, a speaker's connection drops. When she comes back, the app announces her arrival twice and shows her as an ordinary attendee. Kwame, the events developer, needs to know what to review in his Zoom Meeting SDK code.

The Meeting SDK Unreal preflight runbook, in the Zoom plugin of Anthropic's knowledge-work-plugins repository, has three checks for event and state handling. First, correlate meeting and session state changes with participant identity and role. Second, handle reconnect and waiting-room transitions explicitly. Third, keep callback, promise and event handlers idempotent, meaning that running one again has no additional effect; the runbook's stated reason is to avoid duplicate actions.

Kwame ties each state change to who the participant is and what role she holds, writes a dedicated reconnect path, and makes the announcement handler safe to run twice.